`client.beta().deployments()` manages Managed Agents deployments in the Anthropic Rust SDK's beta API. It has eight methods: `create`, `retrieve`, `update`, `list`, `archive`, `pause`, `run` and `unpause`. A `delete` method is not among them. `create` calls `POST /v1/deployments`, while `retrieve` and `update` call GET and POST on `/v1/deployments/{deployment_id}`, and all three return `BetaManagedAgentsDeployment`. `list` calls `GET /v1/deployments` and returns `Page<BetaManagedAgentsDeployment>`.

```rust
client.beta().deployments().create(create_params).await     // DeploymentCreateParams
client.beta().deployments().retrieve(retrieve_params).await // DeploymentRetrieveParams
client.beta().deployments().update(update_params).await     // DeploymentUpdateParams
client.beta().deployments().list(list_params).await         // DeploymentListParams
```